**The agent pause as step zero of a sandbox stop**

The agent pause comes ahead of everything else when you stop a sandbox by hand on self-hosted Claude Managed Agents. It applies to the session's own agent, and that agent can be a coordinator. Its purpose is to keep the tool call from being repeated: if the agent is left unpaused, a new sandbox can run the same tool call again after you stop the old one.